A financial advisor at a small practice has heard that Claude can help with client relationship work, and she has a folder of exported meeting transcripts she hopes to drop in and analyze. She finds Zocks Advisor Intelligence, a plugin in the Claude marketplace that offers seven skills for financial advisors, and wonders whether her uploads will be enough.

They will not. The skills are built exclusively on Zocks' structured meeting intelligence, and every one of them requires the Zocks MCP connection, the link between Claude and Zocks. Without that connection a skill refuses to run. Transcript uploads cannot stand in for it, and neither can any other connector. To use Zocks Advisor Intelligence, she adds the plugin with the "Add to Claude" button on its marketplace page and makes sure the Zocks MCP connection is in place.